An onboarding demo at a shipping company left a dummy claude.ai conversation behind, and its owner has approved removing it. A developer wants a single terminal command for the runbook.

On Claude Enterprise, the Compliance API's Delete chat endpoint does it with an HTTP `DELETE` on the chat's ID:

```bash
curl --fail-with-body -sS -X DELETE \
  "https://api.anthropic.com/v1/compliance/apps/chats/claude_chat_01H5CWunD7RpVJ5bHa8RCkja" \
  -H "x-api-key: $ANTHROPIC_COMPLIANCE_ACCESS_KEY" \
  -H "anthropic-version: 2026-10-21"
```

The environment variable holds a Compliance Access Key, created in claude.ai, with the `delete:compliance_user_data` scope, which is granted apart from the read scope. The command permanently removes the chat, all of its messages and any attached files, and it cannot be undone, so run it only with explicit authorization. Runbook entries for files, project documents and projects can reuse the pattern, because only the URL changes.